**The side effect of unblocking a plugin for a Claude Tag Bundle**

More members than before may get a plugin when you clear its group settings or `not_available` settings. That step is sometimes needed to return a removed plugin to a Bundle, since the plugin is checked again like any addition. Handle it in order: note the current settings, clear them, add the plugin to each Bundle that needs it, then put the settings back. None of this helps an organization that has a restriction on changes, where the Claude Tag API (beta, Claude Enterprise only) can't restore removed plugins.